# Design note: handling `$ref` in MCP tool schemas

**Context.** Model Context Protocol (MCP) proposal SEP-2106, created on 2026-01-06 and in Final status, opens tool schemas to the JSON Schema 2020-12 vocabulary. That vocabulary includes `$ref`, a keyword that points to another schema. Its target can be a location in the same document or an absolute URI.

**Threat.** An implementation that sends an HTTP request for every `$ref` it meets hands attackers two tools. One is server-side request forgery (SSRF), where a malicious tool definition makes the host fetch URLs of the attacker's choosing, internal metadata endpoints among them. The other is fetch amplification, where the definition points at large payloads meant to exhaust resources.

**Default rule.** Implementations MUST NOT automatically dereference a `$ref` that resolves to a network URI. "Automatically" means during normal validation or schema processing with no explicit operator action. The rule covers every target that is neither a same-document JSON Pointer nor an internal `$anchor`.

```json
{ "$ref": "#/$defs/Foo" }
```

The reference above stays inside the document and is outside the prohibition. The one below names a network location and is not fetched automatically.

```json
{ "$ref": "https://example.com/schemas/foo.json" }
```

**Optional mode.** An implementation MAY provide a mode that retrieves non-local references. It MUST ship disabled. It SHOULD restrict fetches to an allowlist of hosts, or at minimum refuse loopback, link-local and private network addresses. It SHOULD also set timeouts and size limits and log each URI it dereferences.

**Failure behavior.** When a schema fails to validate because an external `$ref` was left unresolved, the implementation SHOULD reject the schema instead of quietly treating it as permissive.

The current MCP specification, not the historical SEP, is authoritative for present requirements.